**Q: Which parts of KPMG's business are actually using Claude to change how work gets done?**

Tax and private equity are the two areas that Todd Lohr named. Lohr, who is KPMG US Vice Chair and Head of Client Technology & Innovation, was asked in an interview published by Anthropic on November 23, 2026 what KPMG was building with Claude next. He answered that the work was already underway: "We've already started to put Claude to work to build AI-native ways of working in our business, specifically in tax and private equity."

On the tax side, Lohr said in the same interview that KPMG's tax business runs on a platform called Digital Gateway. With Claude integrated into that platform, KPMG had introduced Digital Gateway Powered by Claude.